**Stopping a Claude plan you bought on your phone**

Marta, a wedding photographer, signed up for Claude Pro on her iPhone during a busy season. Months later she sits at her laptop, wants to stop paying, and wonders whether she has to wait for a special window or can do it from whichever device is nearby.

No waiting is needed: a Claude Pro, Max, or Ultra subscription can be cancelled at any time. The place matters, though. She has to follow the cancellation steps for the platform she signed up on, which is either the web version or Claude Desktop, Claude for iOS, or Claude for Android. For Marta that means Claude for iOS, where she opens the side menu, taps the gear or her initials, taps "Billing," and selects "Manage subscription." Doing it at least 24 hours before her next billing date avoids another charge.